**Q: Is Fullstory MCP for Claude just a way to watch session replays? I assumed it had no analytics side.**

That assumption misses half of it. According to its Claude marketplace listing, Fullstory MCP gives Claude "both halves of product investigation." The first half is analytics, which Claude uses to size a problem. The second half is session replay, which Claude uses to see why the problem happened. The listing's headline for this pairing is "See what actually happened behind every number." So replay is included, but it sits alongside the analytics that tell you how large an issue is.